Feedback on a document does not have to take the form of rewritten text. Claude can place comments on a Google document, and where the document contains suggestions, Claude can respond to them. Both actions depend on the user having connected their documents to Claude, which is what the Google Docs plugin in the Claude marketplace does.